# Administrator questions about maintaining managed MCP servers

These answers concern Claude Desktop on 3P, where managed MCP servers are connectors that an administrator deploys to users.

**Which servers come with the app?**
Microsoft 365, web search, and GitHub ship inside it as built-in connectors.

**Can I set rules for many tools at once?**
From Claude Desktop 19.28495.1, **Test this connection** in the in-app configuration window divides a remote server's tools into **Read-only tools**, **Write/delete tools**, and **Other tools**, following the server's own markings. Selecting **allow**, **ask**, or **blocked** for a group adds a `toolPolicy` row for each tool listed at that time.

**Do edits need a restart?**
In 20.24353.0 or later, additions, changes, and removals of a remote server apply at the app's next configuration check. Users are still asked to restart when:

* the first server is added or the last is removed;
* the server is built in, is local (`stdio`), runs a helper script, uses the `policy-only` transport, or replaces web search or Web Fetch;
* an `ask` or `blocked` rule is set or removed, or a server with one is added or removed;
* a server is removed, or its `url` or `name` changes, while `orgPluginSettings` is set or any server has an `ask` or `blocked` rule;
* `toolTimeoutSec` changes, or another setting that needs a restart changes too.

**Is it safe to edit `name`?**
Wait until each user has opened 20.24353.0 or later once. When `url` changes too, make one change, let every user open Claude Desktop with it, and then make the other. Otherwise Claude can regain tools that a user had turned off or blocked for that server.